An auction house's operations engineer sketches a layout for reaching lot-valuation tools from Claude: two pods in a cluster, one Docker Compose machine in the London office and another in the Geneva office. She wants to know whether the plan is allowed before ordering hardware.

It isn't, because it adds up to four. A Claude Enterprise MCP tunnel runs at most three tunnel clients in total, counted across all of its installs and not per install. An install is one copy of the tunnel stack on a cluster or host. Each Helm pod counts as one tunnel client, and so does each Docker Compose host.

She can fit the limit by setting `gateway.replicaCount` to 1 in the cluster and keeping both hosts, or by keeping two pods and adding only one host. Either layout totals three.